Someone at a book publisher typed "Editoral" when setting up a Claude Enterprise team, and the plan on the table is to delete it and rebuild it with the right spelling. An in-place fix exists.

The Admin API updates a group (its term for such a team) through `POST /v1/organizations/rbac_groups/{rbac_group_id}`. The endpoint can change `name` and nothing else, which is all this correction needs. The Enterprise Admin API key requires the `write:rbac_groups` scope. In the Python SDK the group ID comes first and the new name is a keyword:

```python
import anthropic

client = anthropic.Anthropic()

group = client.beta.organization.rbac_groups.update(
    "rbac_group_01UvWxYzAbCdEfGhIjKlMn", name="Editorial"
)
print(group.name)
```

One case fails: if the group's `source_type` is `scim`, the identity provider provisioned it and owns it, and the rename returns 400. Groups with `source_type: "direct"` accept the change. The endpoint is not available to Claude Console organizations.